**How the clinical-trial-protocol skill runs its full workflow**

The clinical-trial-protocol skill in Anthropic's anthropics/healthcare GitHub repository generates preliminary clinical trial protocols for medical devices or drugs. Its `SKILL.md` acts as an orchestrator: it directs Claude through a series of subskills, which are markdown files holding the instructions for one step each. Progress is stored in waypoints, which are files in the `waypoints/` directory.

Full Protocol mode begins by looking for `waypoints/intervention_metadata.json`. When that file exists, Claude loads it, checks the `completed_steps` array and resumes from the next incomplete step. When it does not exist, the run starts from Step 0.

Six steps follow in order, each tied to one file:

| Step | Subskill file | Coverage |
|---|---|---|
| 0 | `references/00-initialize-intervention.md` | intervention information |
| 1 | `references/01-research-protocols.md` | research on similar protocols |
| 2 | `references/02-protocol-foundation.md` | sections 1-6 |
| 3 | `references/03-protocol-intervention.md` | sections 7-8 |
| 4 | `references/04-protocol-operations.md` | sections 9-12 |
| 5 | `references/05-concatenate-protocol.md` | final concatenation |

These files are loaded on demand. The skill tells Claude: "Do NOT read subskill files in advance. Only read them at the moment of execution." Once a step's file has been read, Claude is to carry out all of the instructions in it.

The same routine applies to every step. A step that the metadata already marks as done is skipped with "✓ Step [X] already complete". Claude is to display "Progress: [X/6] steps complete" together with an estimate of the remaining time. If a step fails, Claude is to ask the user whether to retry or exit, and to save the current state so that the workflow can resume later.